**Finding a forgotten shortcut, and quitting the terminal Inspector**

If you can't remember which keys the current tab accepts, close any open dialog and press the question mark. A complete key reference appears, covering the active tab's own keys too, and a second press hides it again. Leaving the program is possible with either of two keys, `Ctrl+C` or `Esc`, although the latter dismisses a dialog before it quits when one is showing. These are the help (`?`) and exit bindings of the MCP Inspector TUI, the terminal client for exploring MCP servers.